Volunteers at a community theater pick a production from a list, and a detail panel shows information about the notebook the stage-management agent keeps for it. The panel also needs a Save button. So far the developer loads every notebook just to find the one that was clicked.

Each notebook is a memory store in Claude Managed Agents (beta), a workspace-scoped memory that persists across sessions. One path serves a single store, and the HTTP method picks the operation:

```
GET  /v1/memory_stores/{memory_store_id}   (GetMemoryStore)
POST /v1/memory_stores/{memory_store_id}   (UpdateMemoryStore)
```

The panel loads with the `GET`, which returns the store's details, and Save sends the `POST`, which updates the store. The documents inside the store are handled separately under `/v1/memory_stores/{memory_store_id}/memories`. Over raw HTTP, send `anthropic-beta: agent-memory-2026-07-22`; SDK calls under `client.beta.memory_stores.*` in Python and TypeScript add it themselves.